**Q: Relocating a Claude Enterprise MCP tunnel to new infrastructure: delete it and create a fresh one?**

No. Keep the tunnel and move where it runs. One MCP tunnel can have several installs of the tunnel stack, each on its own cluster or host, and a move relies on that. First add an install in the new location, then remove the old install. Removing one install while another remains leaves the tunnel and its connectors in place.

While both installs are up, a request can reach either one, so give the new install the same routes as the old one, and make sure each MCP server accepts a request for a session that began through the other install. Keep the total at three tunnel clients or fewer across both installs during the overlap.